**AWS SigV4 signing for Update Workspace (Claude Platform on AWS)**

AWS SigV4 signing authenticates the curl example of Update Workspace on Claude Platform on AWS, which sends no `Authorization: Bearer` header. Three curl options carry the authentication:

```bash
--aws-sigv4 "aws:amz:$AWS_REGION:aws-external-anthropic" \
--user "$AWS_ACCESS_KEY_ID:$AWS_SECRET_ACCESS_KEY" \
-H "x-amz-security-token: $AWS_SESSION_TOKEN"
```

The `--aws-sigv4` string includes the AWS Region and ends in `aws-external-anthropic`. The `--user` option joins the access key ID and the secret access key with a colon, and the session token travels in the `x-amz-security-token` header.